`any` and `tool` are the `tool_choice` types that turn on forced tool use in the Claude API, which makes Claude call a tool even when a direct answer was possible. With `{"type": "tool", "name": "send_email"}` the developer decides which tool runs. With `{"type": "any"}` a call is still mandatory, but Claude picks among the tools provided. Neither type is accepted everywhere: Claude Fable 5.2, Claude Fable 5.1, Claude Mythos 5.2, Claude Mythos 5.1, Claude Opus 5.6, Claude Opus 5.5, Claude Sonnet 5.6 and Claude Sonnet 5.5 return a 400 error for both.